**Am I right that the policy-starter output is labeled as a draft and comes with more than the policy text?**

Yes on both counts. The policy-starter skill in Anthropic's ai-governance-legal plugin outputs its AI usage policy under this header:

```
DRAFT FOR INTERNAL LEGAL REVIEW — NOT FOR DISTRIBUTION
```

Three other pieces accompany the drafted sections: a sources block, a reviewer note and an adoption checklist.

The skill also says the header signals the scope of the audience. Because the output may be read beyond legal, by HR, IT or all staff, the header is adapted accordingly.